A market data manager at a credit fund is asked whether the analysts' AI assistant can draw on the data vendors they rely on. She also needs to know if this affects her vendor budget.

Anthropic's financial services plugins cover the first question. According to Anthropic's guide "The AI investment firm," these plugins add finance skills to Claude, along with connectors for data providers such as FactSet, S&P Global, LSEG, Morningstar, PitchBook, and Moody's. A connector is the link between Claude and a provider.

The budget question has a condition attached: each provider may require its own subscription. Having the connector does not settle access to the data, so she should check the fund's subscription position with each provider that the analysts want to reach through Claude.